**Null `skill_display_name` on skills that aren't private**

*I already know members' own skills usually have no display name in the skill analytics. What else makes it null? I'm writing fallback logic.*

Four more conditions produce a null `skill_display_name` in Get Skill Usage (`GET /v1/organizations/analytics/skills`), the Claude Enterprise endpoint that requires a `read:analytics` API key:

- The skill comes from an Anthropic-provided plugin, and those names are not resolved.
- The name of an organization skill or plugin can no longer be found, for example because it has since been deleted.
- The row's `skill_name` is already a display name.
- Display-name resolution is not enabled for your organization.

In the third case `skill_name` is readable as it stands, while in the others it may be an opaque skill id.